**Scrutiny drops when Claude builds an output**

Users on Claude.ai checked facts in 5.5% of conversations where Claude created an app, code, a document or an interactive tool, against 9.2% of other conversations, a reported drop of 3.7 percentage points. Identifying missing context fell by 5.2 points, and asking the model to explain its rationale fell by 3.1 points. Anthropic noted that users might be evaluating such outputs through channels it could not observe, such as running the code. This decline in evaluative behavior around artifacts was one of the findings of the February 2026 AI Fluency Index.